**Copy link** is a button in the Share dialog of a Claude plugin, reached from Customize > Plugins through the "..." menu next to the plugin and then "Share." It copies a link to the shared plugin. The link grants no access of its own: it opens the plugin only for people the owner has already shared it with. Anyone else who follows it sees a message that the plugin isn't available. Plugin sharing is a Team and Enterprise plan feature.